For a newsletter comparing finance add-ons for AI assistants, a writer named Callum is building a table of what each one exposes. A reader has asked about one column in particular, the tools whose names refer to events, and Callum wants the exact identifiers. In the Claude marketplace, the Webull plugin, which connects a user's Webull account to Claude, lists eight of them:

- `get_event_bars`
- `get_event_categories`
- `get_event_depth`
- `get_event_events`
- `get_event_instruments`
- `get_event_series`
- `get_event_snapshot`
- `get_event_tick`

All eight share the prefix `get_event_`. Callum copies the names into his table as written, including the doubled-looking `get_event_events`, which is the tool's real name in the Webull listing.